**What happens before live Zoom media arrives**

Live audio, video, transcript, chat and share data from a Zoom meeting reach an app only at the fifth and last step of a sequence. Just before that, the app opens the Media WebSocket, and before that, the Signaling WebSocket. Those two connections follow a webhook named `meeting.rtms_started`, which comes after a meeting begins with the feature enabled. The Zoom plugin in Anthropic's knowledge-work-plugins repository documents this sequence as the flow for Zoom RTMS (Realtime Media Streams).